A jeweler needs the tiny "925" stamp inside a silver ring to stay readable in her ad, yet in the first render it has vanished. The QuickDesign skill in the quickdesign plugin (anthropics/claude-plugins-community) warns that Seedance 2.0 Reference-to-Video may drop fine print and engravings. For visible product text such as a brand wordmark, a hallmark like "925", a model number or a care label, the skill says the model has no obligation to preserve it pixel-faithfully across motion. For ads where label fidelity matters, the skill gives three steps. First, she makes sure the source image, either the banana edit (the edited image the video starts from) or the first-frame reference, preserves the text legibly. Second, she mentions the specific text by name in the prompt. Third, she checks the first and last frames of the rendered video.